"Popular use cases" is a part of Anthropic's Claude Cowork product guide that presents what it describes as seven of the most common ways knowledge workers use Claude Cowork. The range runs from research synthesis and meeting prep to inbox triage and catching up after time away. Every use case follows one layout: the situation, what to ask Cowork, what comes back, and tips for better results. The guide notes that the roles it names are illustrative and that the patterns generalize across a wide range of work.